**`databricks-ai-runtime`**

`databricks-ai-runtime` is a skill in the Databricks plugin for Claude that covers Databricks AI Runtime. Concretely, it deals with one family of CLI commands:

```
databricks air
```

These commands submit and manage GPU training workloads on Databricks serverless compute. According to the skill's description, one intended use is writing and submitting `databricks air` workloads.